**Some tool calls I choose not to execute. Can I simply leave those out of my reply?**

The main loop in Anthropic's Python orchestration mode example for the Claude API never leaves one out. Each `tool_use` block gets a `tool_result` with the matching `tool_use_id`, and all results go back together in one user message:

```python
tool_results.append(
    {
        "type": "tool_result",
        "tool_use_id": block.id,
        "content": output,
        "is_error": is_error,
    }
)
```

Two cases run nothing and still get an answer with `is_error` set to true. When the response's `stop_reason` is `max_tokens`, every call in it receives "cut off at max_tokens, so not run". When the tool name is neither `Workflow` nor `bash`, the content is `unknown tool: <name>`. The loop then appends `{"role": "user", "content": tool_results}` and continues.